# Briefing for Reviewers: Checking a Workbook From the dcf-model Skill

**Subject.** The `dcf-model` skill ("DCF Model Builder") belongs to the model-builder agent plugin in Anthropic's `anthropics/financial-services` GitHub repository. It creates Discounted Cash Flow (DCF) equity valuation models to investment banking standards, using data from SEC filings and analyst reports. The output is an Excel model with cash flow projections, a WACC (weighted average cost of capital) calculation, an executive summary, and sensitivity analysis at the bottom of the DCF sheet. The skill's rules give a reviewer four things to inspect.

**Typed numbers.** A hardcoded figure is legitimate only if it is a raw historical input, an assumption driver (growth rates, WACC inputs, terminal growth) or current market data (share price, debt balance). Anything else should be a formula.

**Provenance.** Each hardcoded value should carry a cell comment reading "Source: [System/Document], [Date], [Reference], [URL if applicable]". The skill has Claude add these as values are created and finish every blue input's comment before moving to the next section, so a note saying "TODO: add source" breaks the rule.

**Scenarios.** Bear, Base and Bull cases appear as separate blocks, with assumptions running horizontally across the projection years. A selector formula of this form picks among them:

```
=IF($B$6=1,[Bear cell],IF($B$6=2,[Base cell],[Bull cell]))
```

The skill asks for verification that such formulas point at the correct block's cells.

**Sensitivity center.** Tables have an odd number of rows and columns, usually 5×5 and sometimes 7×7. Their middle headers equal the base assumptions, for example WACC of 9.0% and terminal growth of 3.0% when those are the model's values. The center cell, shown in bold with fill `#BDD7EE`, must equal the model's implied share price; the skill treats that match as the test of a correctly built table.